A mobile developer keeps three checkouts of one repository side by side, one for each feature branch. He wants his assistant's project setup and saved notes to follow him from folder to folder. He also connected several tools on claude.ai that he has no use for in the terminal.

Claude Code 2.1.63 addressed both points. Project configs and auto memory, the useful context that Claude saves automatically, became shared across git worktrees of the same repository. His three worktrees therefore draw on the same configs and the same memory.

For the unwanted tools, version 2.1.63 added an environment variable that opts out of making claude.ai MCP servers available:

```bash
ENABLE_CLAUDEAI_MCP_SERVERS=false
```

With that variable set to `false`, Claude Code does not make his claude.ai MCP servers available.